**My policy hook does `exit 1` on a violation, like any normal shell script, but Claude Code runs the command regardless. What's wrong?**

The exit code is the problem. Claude Code treats exit code 1 without valid JSON output as a non-blocking error, meaning the hook counts as failed while the action still goes ahead. The exception is a hook whose failure blocks the action, such as one with its `onFailure` field set to `"block"`.

A hook that enforces a policy should use `exit 2`, the code that blocks on events that can block:

```bash
echo "Blocked: rm commands are not allowed" >&2
exit 2
```

The stderr text becomes the message that comes with the block.